**Why does `files` hold an entry when the user never uploaded a document?**

*A colleague swears she only pasted text into claude.ai, yet the Compliance API shows something under `files` on her message. I thought that array meant uploads.*

She can be right, because pasted text is one of the attachment types that `files` covers. On a message from Get chat messages (Claude Enterprise only), the `files` array lists the files and text attachments that the user attached. Examples are PDFs, images, spreadsheets, documents and pasted text, each as claude.ai stored it.

Handle the entry like any other item in that array: pass its `id` to the content endpoint for `files` to download it. Remember also that `files` can be `null` on a message.